Four messages make up a two-turn Claude API chat, yet only two of them are sent when the goal is to summarize turn one and preserve turn two word for word. The opening question and its answer go in `messages`, and the second exchange stays with the application. The illustration below uses placeholder content.

```json
{
  "model": "claude-opus-5-6",
  "max_tokens": 16000,
  "messages": [
    { "role": "user", "content": "First question" },
    { "role": "assistant", "content": "First reply" }
  ],
  "compaction": { "type": "summarize" }
}
```

Sent with the `compact-2026-09-04` beta header, this is the summarizing step of keep-tail compaction.